A log line surprises the developer of a car-dealership listing tool. The orchestration framework she uses to call Claude Opus 4.5 is sending values for `temperature` and `top_k` that she never chose. The dealership wants its descriptions to stay marked as AI-written, so she wonders whether removing just one would do.

Both have to go. When an application needs Anthropic's text watermark, the developer removes each of `temperature`, `top_p`, and `top_k` that a framework or client library sets, since a non-default value for any of them means the output might not be watermarked. This applies to Claude Opus 4.6, Claude Sonnet 4.6, Claude Opus 4.5, Claude Sonnet 4.5, Claude Haiku 4.5, and Claude Opus 3 (model access on request). There are two places to look: the library's settings and the request body it sends. She clears the two values, then confirms in both places that `top_p` is absent too.